A dean of students is planning new support for students affected by sexual violence, but the launch date keeps sliding. He wonders whether an outside crisis organization has ever managed to go live on short notice for a campus.

RAINN, the Rape, Abuse & Incest National Network, did so for one university. CTO William Bondurant told Anthropic that the university approached RAINN while expanding services for students affected by sexual violence on campus, then wasn't sure when it would be ready. He called that normally a problem, "because development timelines don't bend to moving deadlines." With Claude Code, RAINN could move on the university's schedule. When the university said go, RAINN's principal engineers tasked Claude Code with building out the connectors, and RAINN deployed a full WhatsApp, text and phone service within a week. "That velocity is not something I could have delivered otherwise," Bondurant said.